**Should I hold back a tool result when part of the session is out of budget?**

*In my multiagent Claude Managed Agents session, one thread has paused at the spending cap while a different thread is waiting for my custom tool's output. I assume I need to fix the budget before I answer. Right?*

No, answer now. With one thread waiting on a tool ask (a call that needs your result or approval) and another paused at the cap, the session-level `stop_reason` is `requires_action`, not `budget_reached`. Handle it like any other `requires_action`: send the `user.custom_tool_result`, or a `user.tool_confirmation` if the ask is for approval.

Settling the ask doesn't trigger a model request, so responding as usual is fine. It also doesn't lift the cap; the budget-paused work continues only after the budget is updated.